`npx tsx quickstart.ts` runs the TypeScript program of the Claude API quickstart. The Python, C# and Go programs have run commands of their own:

```bash
python quickstart.py    # Python
npx tsx quickstart.ts   # TypeScript
dotnet run              # C#
go run .                # Go
```

The first two commands name the file to execute. The other two name no file: the C# code is in `Program.cs` and the Go code is in `main.go`. Each program uses an Anthropic SDK to send one question and prints the text of the reply.